**Worked example: the acceptance test for the Agent Battle bot**

The bot server in Agent Battle, the "Claude Plays Minecraft" workshop in Anthropic's `anthropics/cwc-workshops` repository, comes with a short acceptance test. `bot.js` runs a mineflayer bot that logs in to Minecraft as "claude", with an Express API on port 8088 and a viewer on port 3007. The test uses both ports.

```bash
./bot/server.sh &
node bot/bot.js &
sleep 30   # wait for world gen + bot spawn

curl -s :8088/state | jq .inventory     # → []
curl -s -XPOST :8088/action -H 'content-type: application/json' \
  -d '{"name":"mine_block","args":{"name":"oak_log","max":3}}'
curl -s :8088/state | jq .inventory     # → oak_log x3
curl -s -XPOST :8088/action -H 'content-type: application/json' \
  -d '{"name":"craft_item","args":{"name":"oak_planks"}}'
curl -s :8088/state | jq .inventory     # → oak_planks present
```

After the 30-second pause for world generation and spawning, the inventory should be empty. The `mine_block` call asks for oak logs with `max` set to 3, and at http://localhost:3007 the bot can be seen walking to a tree and punching it. Three `oak_log` should then be in the inventory. The `craft_item` call passes when `oak_planks` appears.

Each request body has the form `{"name": "...", "args": {...}}`, and the reply is `{"ok":true,...}` or `{"ok":false,"error":"reason"}`. The bot handles one action at a time, so a crafting request sent while mining is still running would get HTTP 409 with `{ok:false,error:"busy"}`.

Only two of the eight actions are exercised: `mine_block` `{name, max?}` and `craft_item` `{name, count?}`, where `?` marks an optional argument. The other six are `smelt` `{input, fuel, count?}`, `go_near` `{block_name?, entity_name?, pos?}`, `place_block` `{name, against?}`, `equip` `{name, destination?}`, `drop` `{name, count?}` and `chat` `{text}`.